**Why a dropped MCP stream cannot be resumed**

A dropped connection ends a Model Context Protocol (MCP) request over HTTP instead of pausing it, under the stateless design of SEP-2575 ("Make MCP Stateless", a Final proposal created 2025-06-18). To pick a stream up again, a server would have to hold state for each request through the failure, and stateless-by-default MCP avoids exactly that. For this reason the proposal eliminates resumable SSE (`text/event-stream`) streams, meaning reconnection via `Last-Event-ID`. Any change after finalization is found in the current specification's changelog.